**Design note: an unattended nightly refactoring job on Claude Managed Agents (Java)**

*Context.* A scheduled Java service asks a Managed Agents agent to tidy code each night. The task description involves no web lookups, and no engineer is present while it runs.

*Provisioning.* Managed Agents work in two steps. An agent, which is reusable and versioned, is created with `client.beta().agents().create(AgentCreateParams...)`. A session, which is one run that refers to that agent, is started with `client.beta().sessions().create(SessionCreateParams...)`. We perform the first step once during setup and store the agent's ID. The nightly job performs only the second step.

*Agent reference.* Updating an agent in a way that changes it produces a new version, so each session names both the ID and the version it uses:

```java
var agentRef = BetaManagedAgentsAgentParams.builder()
    .id(agent.id())
    .version(agent.version())
    .build();
```

This object goes into `SessionCreateParams.builder().agent(agentRef)`.

*Web access.* The agent toolset's `web_fetch` and `web_search` tools stay disabled. The rule is to set `enabled` to true only when the described job needs the web, and this one does not. The same choice would apply if the job were open-ended or general-purpose.

*Approvals.* The agent uses the `auto` permission policy, available from Java SDK 2.63.0. Under it, a tool call may stop and wait for approval, which our event-streaming loop has to supply. Nobody watches the nightly run, so the loop responds `deny`.

*Rejected alternative.* We considered having the loop respond `allow` to each paused call. That pattern should never be used, so it was dropped.